**Five misleading signals in spreadsheet work, according to the xlsx skill**

Anthropic's xlsx skill gives Claude instructions for spreadsheet files and includes `recalc.py`, a script that computes formulas with LibreOffice and reports in JSON. It describes several situations in which appearances mislead.

**A correct-looking total.** A number computed in Python and written into a cell does not move when the inputs do. The skill asks for formulas, never hardcoded results, as in `sheet['B10'] = '=SUM(B2:B9)'`.

**Formula cells that seem empty.** `openpyxl` writes formulas as strings with no cached values, so `pandas`, `load_workbook(data_only=True)` and most previewers read each one as `None` until the file is recalculated. Recalculation is mandatory for any file containing formulas.

**An exit code of 0.** A run that ends with the status `errors_found` exits 0. The only non-zero exit comes with JSON that has an `error` key in place of `status`, which means that nothing was recalculated.

**A `#NAME?` on a sound formula, or a plausible value beside it.** The report's `not_computed` list names formulas LibreOffice cannot evaluate. A sound formula that depends on one of them, directly or indirectly, shows `#NAME?` as well, and Claude is to leave it and inform the user. A cell that tests a listed formula, such as `IFERROR(B1,0)`, gets LibreOffice's fallback instead, and a value that a listed cell kept may be stale. The skill says to disclose this.

**A hand-edited formula with no reported error.** When sheet XML has been edited, a mistake that keeps its value is listed, not reported. Deleting the `<v>` element of each changed formula is the skill's instruction for that case.